Thirteen tools give Claude its means of querying and exploring observability data in a user's honeycomb.io account. Two have names starting with `list_`, namely `list_datasets` and `list_environments`. Eight start with `get_`: `get_dataset`, `get_dataset_columns`, `get_environment`, `get_query_history`, `get_slos`, `get_team_info`, `get_trace` and `get_triggers`. The remaining three are `run_unsaved_query`, `search_columns` and `feedback`. Together they make up the tool set of the Honeycomb connector in the Claude marketplace.